The Website Redesign & Landing Page Design plugin from the Claude marketplace does not require the user to own a website already. Its listing addresses this case directly with the words "No site yet? Link a page you like." A person starting from scratch supplies the link to someone else's page that they like, and that page takes the place of their own as the starting link.